**`agent` and `budget` in `session.updated`**

`agent` and `budget` are optional fields of the Managed Agents `session.updated` event (beta, Claude API), which follows an UpdateSession request. `agent` appears only when the update changed the agent's tools or mcp_servers, and it is then the full materialised snapshot of the effective configuration, not a diff. `budget` appears only when the budget changed. It holds the new budget when one was set or replaced, and null when the update removed it, as in this abridged event:

```json
{
  "type": "session.updated",
  "budget": null
}
```